An alerting rule that fires on every error report will fire twice for one failed dynamic workflow run in Claude Managed Agents (beta). The error goes out first on `workflow_run.error` and again inside the `result` of `workflow_run.status_ended`, whose `result.type` is `"error"`. Both events carry the run's `workflow_run_id`, which lets the rule recognize the duplicate. The earlier report does not mark the end of the run, and monitoring should continue until `workflow_run.status_ended` has arrived.